The owner of a small bakery wants a poster for the shop window, and he has drafted three paragraphs about his sourdough that he hopes to fit on it. He wonders how much of that writing belongs in a piece made with Claude.

Under the canvas-design skill in Anthropic's anthropics/skills repository, very little of it does. The skill has Claude begin with a design philosophy, which it defines as an aesthetic worldview to be expressed through design. Its spatial expression principle says ideas communicate "through space, form, color, composition - not paragraphs." Its minimal text principle says text is sparse, essential-only, never lengthy and integrated as a visual element.

For the baker, this means the instructions favor a few essential words that work as part of the picture, with shape and color carrying the rest.